**Plan: vault a broad admin secret, let the agent's script exchange it for a session token at startup. Any holes? This is on Claude Managed Agents.**

Two. First, the token that the script fetches with the stored secret arrives in the sandbox unredacted; the placeholder protects only what is in the vault. Do the exchange yourself in your application, then store the resulting third-party token in the vault. Second, the breadth of the key matters even when its value is hidden, since the agent can do anything the key permits. Go to the service that issued it and cut its permissions down to what the agent needs. Managed Agents is in beta, and its vault doesn't narrow a key's permissions for you.